**What does Access Transparency actually do, and can I disable it later? I'm also not sure which of our workspaces have it.**

Access Transparency keeps a record of when Anthropic personnel access the data it covers. After it turns on, you have no way to turn it off, so treat it as permanent. On Claude Platform on AWS, it's tied to steps in setting up Enterprise Frontier Safeguards (EFS, in beta): enabling EFS on a workspace or attaching a customer-managed key turns it on for that workspace.

To learn where it is already active, ask your Anthropic account team. They can tell you which of your organizations and workspaces have Access Transparency.